**Q: I'm new to ad tech and curious how a company like Advolve gets started. What did it automate first?**

Advolve began with the ad creative itself. According to co-founder João Sobreira, quoted in Anthropic's case study, the company started by generating static creative assets and copywriting. It built an end-to-end system of AI agents that both generate and evaluate each layer of an asset. Sobreira named four such layers: background, art, fonts and copywriting. The agents base their work on data from successful past ads. Campaign configuration, deployment and optimization came afterward, as a later expansion of Advolve's platform, which uses Claude as its central orchestrator.